**Q: Need a user's Zoom recordings for a date range, with download links. GraphQL query?**

The GraphQL examples in the Zoom plugin, a partner-built plugin in Anthropic's knowledge-work-plugins repository, nest `recordings(from: $from, to: $to, first: 50)` under `user(id: $userId)` for the beta Zoom GraphQL API. The range variables `$from` and `$to` are of type `DateTime!`. Each recording node offers `totalSize` and a `recordingFiles` field with `id`, `fileType`, `fileSize` and `downloadUrl`, the last being the link you want.

```graphql
query GetRecordings($userId: ID!, $from: DateTime!, $to: DateTime!) {
  user(id: $userId) {
    recordings(from: $from, to: $to, first: 50) {
      edges {
        node {
          id
          topic
          totalSize
          recordingFiles { id fileType fileSize downloadUrl }
        }
      }
    }
  }
}
```